**I'm new to email security. What happens to a message when it goes through Doppel?**

It passes through a funnel, as Anthropic's Doppel case study lays out. Fast machine learning models screen the email first. If it looks suspicious, a small LLM analyzes it more deeply, examining the content, the sender's behavior and authentication, links and attachments, and attacker infrastructure mapped in Doppel's Threat Graph. Every email ends up with one of four verdicts, malicious, spam, graymail or benign, plus a plain-language explanation. For a malicious email, Doppel traces the sender domains and links back to their source, and where authorized it can request takedowns of related infrastructure.